**Design note: dividing the work for Linked billing (Claude Platform OAuth, beta)**

Our app will use Linked billing on the Claude API, a beta feature under which a customer's Claude organization pays, at its own rates, for the usage that our app bills to it. This note assigns the pieces.

*Front end.* We don't need to invent the look of the linking control. Claude Platform defines one for Linked billing, labeled "Link your Claude organization", and supplies its logo and colors along with the HTML and CSS. The front-end team will build from that definition. Screens for approving the app, setting its monthly spend cap and unlinking it are out of scope, because customers do those things on Anthropic's pages.

*Back end.* Engineers will follow Anthropic's "Link and bill a customer" guide, which covers both making the link and billing requests to the linked customer. That walkthrough opens with a test customer, so our first milestone is one test customer linked and billed. One caution applies while testing: removing the test user who approved a connection from the app's **Test users** list ends that connection, and the customer receives no email about it.

*Link status.* Anthropic sends us neither a webhook event nor an email when a customer unlinks. The back end therefore needs a schedule for checking whether customers remain linked. After a connection ends with nothing replacing it, and while our app still exists, requests billed to that customer are typically refused within about 10 seconds with `user_profile_billing_not_authorized`.

*Support.* Agents should direct customers to the Linked platforms page in their Claude Console. There, Admin or Billing members can see what our app has cost this month, set a cap, or unlink.